**What should the callback page say once the exchange succeeds?**

Tell the customer that they are linked, and stop short of telling them that billing is active. An organization is able to finish linking at a time when Anthropic can't yet bill it, and having no billing set up is one such case. The success of the code exchange with `auth.claude.com` therefore supports only the narrower statement. This wording advice applies to Linked billing, the beta Claude Platform OAuth feature for charging Claude API requests to a customer.